**Saving your time for the decision and giving reviewers a familiar layout**

Reviewers expect a design doc to arrive with the usual sections and headings. In Claude Cowork, that match comes from giving Claude the team's RFC (design proposal) template to follow. The author, meanwhile, is best occupied with the judgment call while Claude takes care of structuring the document and looking things up. That division of labor is set in the prompt, by telling Claude which parts the author will fill in.